**`onWindowsProfileGrantProgress` (Anthropic Sandbox Runtime)**

`onWindowsProfileGrantProgress` is an option of srt's `initialize()` on Windows (alpha). It reports progress while `initialize()` automatically re-runs the read grant on the user's profile, so an application can tell the user why the session has not started. That refresh can take minutes on a large profile, once. It is allowed the same 30 minutes as the install. A run that takes longer rejects with `srt_win_timeout` and no session starts. The next start skips the trees already finished, but a single tree is walked again from its top.